**I copied the three-field advisor example and it works. What behavior did I accept by skipping every optional setting?**

You accepted three defaults of the advisor tool (beta, Messages API), which lets an executor model consult a stronger advisor model. Given this definition:

```json
{"type": "advisor_20260301", "name": "advisor", "model": "claude-opus-5-6"}
```

- `max_uses` is unlimited, so nothing caps how many advisor calls the executor makes in a turn.
- `max_tokens` falls back to the advisor model's own output cap for each call.
- `caching` is `null`, which means that the advisor's transcript gets no prompt caching across calls.

Add any of the three to the tool definition when you want a call limit, a shorter advisor output or caching.